**Getting web images into Claude's answers in Claude Desktop on 3P**

To have Claude find images on the web and show them in the Claude tab, an administrator of Claude Desktop on third-party (3P) needs three things: version 20.10192.0 or later, the built-in `websearch` server using `brave` as its `provider`, and one setting turned on, since the feature starts disabled. Turning it on has a side effect: ready-made cards are enabled as well, and they don't appear in records of Claude's responses. The setting is **Interactive content**, whose key is `mcpAppWidgetsEnabled`, set to `true`.